**Q: LG CNS construction system migration with Claude Code: how long, how much, and did it ship?**

It took seven months, came in at roughly 50% of the cost of a conventional rebuild, and went live in June 2026. LG CNS, the IT services arm of LG Group, delivered the work between November 2025 and June 2026. The project was a next-generation rebuild of a 20-year-old project management system that a Korean construction company used to run its projects. Anthropic's case study sizes it as a multi-billion-won rebuild, which it also describes as a multi-million dollar system migration. The 50% figure is an approximate comparison against what a conventional rebuild would have cost.